**Two requests to one PDF Skill: a walkthrough**

Consider an Agent Skill named `pdf-processing`, laid out as a high-level guide with references. Its `SKILL.md` contains YAML frontmatter, a short quick start and links to detail files:

````markdown
---
name: pdf-processing
description: Extracts text and tables from PDF files, fills forms, and merges documents. Use when working with PDF files or when the user mentions PDFs, forms, or document extraction.
---

## Quick start

```python
import pdfplumber
with pdfplumber.open("file.pdf") as pdf:
    text = pdf.pages[0].extract_text()
```

## Advanced features

**Form filling**: See [FORMS.md](FORMS.md) for complete guide
**API reference**: See [REFERENCE.md](REFERENCE.md) for all methods
````

**Request one: pull the text from the first page.** The Python quick start covers this. Claude loads linked files only when needed, so `FORMS.md` and `REFERENCE.md` can stay closed.

**Request two: fill in a form.** Now `FORMS.md` is relevant. Form filling is a complex operation, so the Skill should spell it out as clear, sequential steps, which keep Claude from skipping critical validation. Because this Skill ships scripts, each step can state its exact command:

1. Run `python scripts/analyze_form.py input.pdf` to extract the form fields and their locations into `fields.json`.
2. Edit `fields.json`, adding a value for each field.
3. Run `python scripts/validate_fields.py fields.json`, and fix any errors before moving on.
4. Run `python scripts/fill_form.py input.pdf fields.json output.pdf`.
5. Run `python scripts/verify_output.py output.pdf`.

A failure at step 5 sends the workflow back to step 2, where the field mapping is corrected.